**Four wrong assumptions about client-side fallback retries**

With client-side fallback, a beta feature of Claude Platform, SDK middleware takes a refused request and retries it on models that the developer lists, one fallback entry per model. These assumptions lead to confusing results.

*"It is limited to one model family."* Twelve models are supported: claude-fable-5, claude-fable-5-1, claude-fable-5-2, claude-mythos-5, claude-mythos-5-1, claude-mythos-5-2, claude-opus-5, claude-opus-5-5, claude-opus-5-6, claude-sonnet-5-5, claude-sonnet-5-6 and claude-haiku-5-5.

*"The retry adapts my settings to the fallback model."* It sends the settings of the original request, and the fallback model might refuse to accept one of them, which produces a 400 error. `speed: "fast"` commonly causes this. The developer adapts the request by editing the fallback entry, where the field from the error message gets a new value or `null`, which strips it from the retry.

*"Every 400 error on a retry is handled the same way."* When the error is `thread_fingerprint_mismatch`, the fix is to follow client-side fallback's rules for message threads.

*"Adding `fallbacks` to the request gives an extra layer of protection."* The `fallbacks` parameter does what the middleware already does, and the SDK rejects the combination before sending, with an error that `fallbacks` isn't supported with the middleware. Use a client with no middleware for that request, or take the parameter out.